A chat command at a car-rental company posts the current throttles to the team channel. After a developer capped the fetch at three entries to keep messages short, several models vanished from the report.

Pagination in Claude Platform's Rate Limits API starts only when a client asks for it. On both list endpoints (organization and workspace), omitting `limit` returns every remaining entry, with `next_page` set to `null`. Passing `limit`, which ranges from 1 to 1,000, can cut the list short. In that case `next_page` holds a cursor to send back as `page`, along with the same filters:

```
First request:  ?group_type=model_group&limit=3
Next request:   ?group_type=model_group&limit=3&page=<next_page value>
```

The bot can either drop `limit` or loop on `next_page`, posting one message per page until the field is `null`. These endpoints belong to the Admin API and need Admin API credentials.